A contract attorney is opening a file for a client's software subscription and is unsure how the deal should be categorized and what sensitivity label is available. The intake that the `matter-workspace` skill runs for `new <slug>`, in the commercial-legal plugin of Anthropic's claude-for-legal repository, offers set choices for both. The skill tells Claude to read the practice profile for typical categories, and for commercial-legal the matter types are vendor MSA, customer agreement, NDA, SaaS subscription, amendment, renewal or other. Her deal fits SaaS subscription. The confidentiality level is one of standard, heightened or clean-team. Choosing heightened prompts extra care in cross-matter settings, meaning settings that involve more than one matter. Her answers go into the new matter's `matter.md` file.